# How to verify a Claude Code session token in Node.js with jose

Claude Code self-hosted environments, in public beta on Team and Enterprise plans, run cloud sessions on infrastructure you operate. Each session receives a signed JWT in `CLAUDE_CODE_SESSION_ACCESS_TOKEN` and can present it to your internal services as a bearer credential. A session behind a self-hosted Agent Proxy gets, by default, a token that works only through the proxy, so register the runner directly if your services need to verify tokens.

```typescript
import { createRemoteJWKSet, jwtVerify } from "jose";

const JWKS = createRemoteJWKSet(
  new URL("https://api.anthropic.com/v1/code/.well-known/jwks.json")
);
const PREFIX = "sk-ant-cc-";
const EXPECTED_POOL_ID = "ccpool_...";

export async function verifySessionToken(raw: string) {
  if (!raw.startsWith(PREFIX)) {
    throw new Error("not a self-hosted runner session token");
  }
  const { payload } = await jwtVerify(raw.slice(PREFIX.length), JWKS, {
    issuer: "ccr",
    audience: EXPECTED_POOL_ID,
    algorithms: ["ES256", "ES384", "ES512"],
  });
  if (payload["ccr:role"] !== "session_worker") {
    throw new Error("token is not a session_worker token");
  }
  return { sessionId: payload["ccr:session_id"] as string };
}
```

1. **Set the audience.** Replace `ccpool_...` with your environment ID. The `aud` array always holds `anthropic-api`, so checking that entry doesn't scope the token to you. The environment ID, which also appears as `ccr:pool_id`, is the entry to verify.
2. **Keep the fixed values.** Session tokens always have `iss` equal to `ccr` and `ccr:role` equal to `session_worker`. The role comparison is your own code, placed after `jwtVerify`.
3. **Expect short lifetimes.** `iat` and `exp` are Unix timestamps. A token lasts four hours by default and eight hours at most.
4. **Use the session ID.** `ccr:session_id` has the form `cse_...`. It equals the suffix of `sub` (`ccr:session:<session_id>`) and the string in `CLAUDE_CODE_REMOTE_SESSION_ID`. Lifecycle hooks receive `CLAUDE_RUNNER_SESSION_ID` instead, and swapping `cse_` for `session_` produces that value.

The payload also carries `ccr:org_id`, your Anthropic organization ID, and `jti`, which uniquely identifies the token.